**Does signing a member out through the API get logged under a different name than clicking the button on the Members page in Claude Enterprise?**

Both use one event name: `org_user_trusted_devices_revoked`. It is recorded for each Admin API sign-out that completes (the endpoint is in beta) and for the **Sign out everywhere** action, so a search for that event covers either route.

The event turns up in as many as two places. Owners see it in the audit log export that they download in claude.ai. Organizations with the Compliance API also see it in the Activity Feed, where the entry includes counts of the trusted devices and sessions that the request ended. A request that stops partway is the exception: it stays out of the audit log and appears only in the Activity Feed.